# Getting the details for a browser-side login from a remote script

A remote script that needs OAuth completed in a browser can ask the MCP Inspector CLI for four JSON fields about a `--server-url`: `apiToken`, `oauthStatePath`, `portForwardCmd` and `deepLink`, a link that opens an already connected Inspector. The web client accepts that link only if it includes an `autoConnect` token, which requires the shell's `MCP_INSPECTOR_API_TOKEN` to match the one known to the running web Inspector. The CLI writes the fields and exits when given `--print-handoff`.

```bash
mcp-inspector --cli --server-url https://api.example/mcp --print-handoff
```